**Reusing a CLI-installed plugin in the Agent SDK**

*I installed a plugin in the Claude Code CLI with `/plugin install my-plugin@marketplace`. I assumed that makes it CLI-only and that I'd have to rebuild it for my Agent SDK app. True?*

No rebuild is needed. A plugin installed through the Claude Code CLI can still be used in the Claude Agent SDK: provide its installation path in the `plugins` option, in an entry whose `type` is `"local"`. CLI-installed plugins are found under `~/.claude/plugins/`, so look there for the plugin's directory.

Take care with how you write the path. The SDK doesn't expand a tilde, so spell out the home directory in full. If the path doesn't exist, the SDK skips that plugin and the session continues, so confirm it loaded by checking the `plugins` list in the init message.